**Frame-based video analysis on Claude Opus 4.5 and Claude Opus 4.6**

Frame-based analysis is a way to use Claude Opus 4.5 and Claude Opus 4.6 on video: the video is broken up into frames, which are still images, and the model analyzes those. Both models have improved vision compared with previous Claude models and do particularly well on image processing and data extraction when several images are in context.